The `customer_type` field in Claude Code Analytics API records gives the type of customer account and has two possible values, `api` and `subscription`. The value doesn't change what the record covers: every record, with either value, describes usage authenticated against the organization's Claude Console organization. In a response the field appears as a string at the top level of a record:

```json
"customer_type": "api"
```